**Code-execution tool result blocks in the Skill file workflow**

Code-execution tool result blocks are the parts of a Claude Messages API response where an Agent Skill's output files get reported. They are step two of a four-step sequence:

1. The Skill (a folder of instructions, scripts and resources) creates files while code executes.
2. Each created file gets a `file_id` inside these result blocks.
3. The developer downloads the content with the Files API.
4. The application saves the file locally or processes it as needed.